# Continuing a fork, and why older checkpoints are missing from it

Rewinding a forked session to a file checkpoint from before the fork is not possible in the TypeScript Agent SDK, because a fork leaves the original session's file checkpoints behind. What you can do is carry on the conversation: hand the new session's UUID to `query()` through `resume`. That UUID arrives in the `{ sessionId }` object returned by `forkSession()`.

```typescript
import { forkSession, query } from "@anthropic-ai/claude-agent-sdk";

// originalId is the UUID of the session being forked
const fork = await forkSession(originalId);

for await (const msg of query({
  prompt: "Continue from here",
  options: { resume: fork.sessionId },
})) {
  console.log(msg);
}
```